**Our Claude Enterprise MCP tunnel runs on a single Docker Compose host. Will it keep accepting requests while I apply a config change?**

With the standard procedure, no. That procedure stops the tunnel client and recreates it together with the proxy. The host takes no new requests until the open calls end and the new tunnel client connects. Open calls get up to 60 seconds.

A separate no-gap procedure keeps a single host serving by starting a second Compose project from the same directory before the first is stopped. It has four conditions:

- The tunnel is below its tunnel client limit.
- `docker-compose.yaml` has no service other than `setup`, `mcp-proxy` and `tunnel-client`.
- The file has no `name`, `networks`, `ports`, `container_name` or named volume.
- Your MCP servers don't use the first project's Docker network.